Devon has just installed the MCP Python SDK and is looking at an empty editor, unsure what the smallest working layout of an MCP server file is. He wants the skeleton before he thinks about tools for his office's room booking system.

With version 2 of the MCP Python SDK, he creates a file named `server.py` containing an import, a line that creates the server and a line that starts it:

```python
from mcp.server import MCPServer

mcp = MCPServer("rooms")

# your tools go here

if __name__ == "__main__":
    mcp.run()
```

The line `mcp = MCPServer("rooms")` creates the MCP server, and `mcp.run()` starts it. Tools belong between those two lines and use the `mcp` variable: each one is a Python function with `@mcp.tool()` on the line above it. Any further imports that the tools need go at the top of the file.